Server-Sent Events (SSE) is the mechanism by which streamed Claude API responses reach a Ruby program. To see which kinds of events arrive during a reply, open a stream and print the type of each one. In the Anthropic Ruby SDK, the method that opens the stream is `anthropic.messages.stream`, and `each` walks through what it delivers.

```ruby
anthropic = Anthropic::Client.new
stream = anthropic.messages.stream(
  max_tokens: 1024,
  messages: [{role: "user", content: "Write a haiku about rain."}],
  model: Anthropic::Model::CLAUDE_OPUS_5_6
)

stream.each { |message| puts(message.type) }
```